**Q: Experienced with ML benchmarks, less so with LLM apps. What separates a good eval for a Claude product from a bad one? Structure? Tooling?**

Neither is the main thing. The exact shape of the eval matters much less than two reactions from the person who owns the app. Looking at the input examples, they should be able to say "yes, those are the cases I care about." Looking at the grades, they should be able to say "yes, that's measuring the right thing."

So a short script over inputs that the owner recognizes, graded in a way they agree with, passes the test. A polished harness whose cases look foreign to the owner, or whose scores reward something they don't value, fails it. Put the review effort into the inputs and the grades for your Claude app before the packaging.